Before turning Claude on in a list of approved Slack channels, a developer at a translation agency wrote extra code to copy each channel's instructions and model, then write them back afterward. She worried that repeating setup on an existing channel would reset the Portuguese team's carefully tuned configuration.

That backup step is unnecessary. In the Claude Tag API (beta, for Claude Enterprise organizations only), setting up a channel with `enabled` set to `true` keeps the other settings of a channel that is already set up. The field is `Enabled` in C# and Go. She can therefore run one setup step across the whole approved list, whether or not a channel was set up before. Right after each setup, she attaches each Bundle, a named set of access, that the channel needs, so that its first session has its tools.